**Q: My Claude Code hooks all use `exit 2` to block things. Is that the only way a hook can tell Claude Code what to do?**

No. Hooks, the handlers that Claude Code runs automatically at points in its lifecycle, can also signal through JSON output. Exit codes give a hook only two options: block or stay silent. For finer-grained control, have the hook exit 0 instead of 2 and print a JSON object to stdout. Claude Code reads specific fields from that object, including decision control fields for blocking an action, allowing it, or escalating it to the user.

This output, for example, ends Claude's current turn and shows the user a message:

```json
{ "continue": false, "stopReason": "Build failed, fix errors before continuing" }
```